`InvokeModel` on Amazon Bedrock, along with its streaming version, splits the two IDs of an Enterprise Frontier Safeguards (EFS) request between header and body. The end customer's project ID travels in the `X-Amzn-Bedrock-ProjectIdentifier` header, and `user_profile_id` travels in the body. Because the Anthropic SDK's `bedrock-runtime` client calls `InvokeModel`, the same placement applies there. Its workspace ID argument does not name the project. In Python, these two arguments to `client.messages.create` carry the IDs:

```python
user_profile_id="uprof_011CZkZCu8hGbp5mYRQgUmz9",
extra_headers={"X-Amzn-Bedrock-ProjectIdentifier": "proj_abc123def456"},
```